**When Claude Code uses certificates installed in the operating system**

A private certificate authority installed in a machine's OS trust store is read by Claude Code by default under either of two conditions: Claude Code is the native binary, or it runs on Node 22.15 or later. This is the first thing to check when `/login` to a Claude apps gateway cannot verify the gateway's TLS certificate even though the authority is installed on the host. The variable that governs this trust store behavior is `CLAUDE_CODE_CERT_STORE`.